**Dynamic Client Registration (DCR) in MCP**

Dynamic Client Registration (DCR) lets a client register with an authorization server at runtime through the server's `registration_endpoint`. It is deprecated as of Model Context Protocol (MCP) version `2026-07-28`, and new implementations should use Client ID Metadata Documents (CIMD) instead. Existing MCP clients can still fall back to DCR before asking the user for a client ID and secret. That fallback applies when the authorization server doesn't support CIMD and allows runtime registration.